# Questions About How Far an `always_ask` Update Reaches

These answers cover Claude Managed Agents on Amazon Bedrock, which is in beta. The `always_ask` permission policy makes each tool call wait for approval. Assume the agent has already been updated to use it.

**Will sessions that are already open begin asking for approval?**

No. An update to the agent's permission policy does not reach existing sessions. Archive every existing session of the agent and start a new one in its place. The same applies to existing sessions of any coordinator that lists the agent.

**Is every new session covered, then?**

Two kinds are missed: those that name an older version of the agent, and those that override the agent's tools. After the update, review how your application starts sessions and look for both patterns.

**Why does an override escape the change?**

A session's override replaces the agent's tools, so the agent's policies are not the ones in use. The override needs its own `{"type": "always_ask"}`, on the toolset's `default_config.permission_policy` (Java, PHP: `defaultConfig.permissionPolicy`; C#, Go: `DefaultConfig.PermissionPolicy`) and on each `configs` (C#, Go: `Configs`) entry that names a different policy.

**The agent works under a coordinator. Does the coordinator pick up the change?**

A coordinator is an agent of the `coordinator` multiagent type that lists other agents. Its new sessions do not get the policy change until the coordinator itself is updated to name the agent's new version. Starting a fresh coordinator session before that update leaves the earlier policy in effect for the listed agent, so update the coordinator before archiving and replacing its sessions.